**Decision guide: which Microsoft Learn tool fits the task**

The Microsoft Learn plugin can be added to Claude from its page in the Claude marketplace, claude.com/marketplace/plugins/microsoft-learn. It is meant for searching trusted Microsoft docs in support of development work. The plugin's server, the Microsoft Learn MCP Server, provides three tools, which are named operations that an AI client can call. The server supports three activities, and the tool names line up with them.

| What the developer needs | Activity the server allows | Tool with the matching name |
|---|---|---|
| To find where Microsoft's docs cover a topic | Search through documentation | `microsoft_docs_search` |
| To read one article from start to finish | Fetch a complete article | `microsoft_docs_fetch` |
| To look for example code | Search through code samples | `microsoft_code_sample_search` |

**When the topic is known but the article is not.** A documentation search is the fitting activity, which points to `microsoft_docs_search`.

**When the whole text of an article is wanted.** The server can fetch a complete article, and `microsoft_docs_fetch` is the only one of the three tools with "fetch" in its name.

**When the goal is sample code.** Code samples have their own search, and the name to look for is `microsoft_code_sample_search`.

The names follow a pattern that makes them easier to remember. All three begin with `microsoft_`, two continue with `docs_`, and two end in `_search`. The tool `microsoft_docs_search` belongs to both pairs.